**Intercom connector: reference entry**

Intercom appears in the Claude marketplace on claude.com as a connector, at https://claude.com/marketplace/plugins/intercom-connector. The page carries an "Add to Claude" option and summarizes the connector in one line: "Access to Intercom data for better customer insights."

**What it reaches**

The listing calls the component behind the connector the Intercom MCP Server. According to the listing, this server gives AI tools access to customer data of three kinds:

1. Conversations
2. Tickets
3. User data

**Tools**

Six tools are listed for the Intercom MCP Server. Their names, in the order that the marketplace page gives them, are:

```
search
fetch
search_conversations
get_conversation
search_contacts
get_contact
```

The names fall into three pairs. Two of them, `search` and `fetch`, are single verbs that name no kind of record. Another two, `search_conversations` and `get_conversation`, refer to conversations. The last two, `search_contacts` and `get_contact`, refer to contacts. In the four longer names, the `search_` form takes a plural noun and the `get_` form takes a singular one, so the correct spellings are `search_contacts` with a final "s" and `get_contact` without it.

Tickets are among the three kinds of data that the listing says the server opens to AI tools, although none of the six tool names contains the word "ticket".